AWS Bedrock has two endpoints, as the commerce-agents deployment guide from Anthropic describes them. Mantle speaks the Messages API and takes dateless ids with the `anthropic.` prefix, drawn from its own lineup. The Invoke API takes inference-profile ids from your account's catalog. Those ids are region-prefixed, and older ones are dated and end in `-v1:0`.

```
Mantle       anthropic.<SERVED_MODEL>
Invoke API   <INFERENCE_PROFILE_ID>
```